**Claude Desktop settings in Organization settings**

Organization settings now gives an organization's Owners a place to set the most-used Claude Desktop settings. According to Anthropic's announcement in the claude.com changelog, an Owner sets these values there with no device management push. The announcement refers to the most-used Desktop settings, and it carries a condition: managing Desktop settings is in beta on Claude Enterprise.